**The key server is back, but Anthropic has stopped checking it**

Amara's team at an online retailer had its signing key endpoint down over a weekend. It is repaired now, yet the server logs show no new fetches from Anthropic.

The explanation is on the federation issuer, the Claude API's record of an identity provider trusted for workload identity federation. When `jwks_polling_disabled_at` is set, Anthropic's JWKS poller, which fetches the issuer's signing keys, has paused polling for that issuer after repeated fetch failures.

Once the upstream JWKS endpoint is fixed, Amara re-enables polling by sending this through the issuer update endpoint (a POST):

```json
{ "jwks_polling_disabled": false }
```

The request field is `jwks_polling_disabled`, without the `_at` suffix of the response field. She may need a Console session for the change if the issuer backs a rule with any scope other than `workspace:developer` or `workspace:inference`.